Four ski resorts publish the snow reports that a winter-sports app summarizes each morning. Its developer wants the agent to read those sites, and assumes that permitting them affects only searching and page fetching.

In Claude Managed Agents, an environment with `limited` networking lets `web_search` and `web_fetch` reach only the hosts named in `allowed_hosts`. The four resort sites therefore have to be listed there, or the tools cannot read them; with no hosts listed, they return no page or search result.

The assumption about scope is wrong, though. A listed host is open to the sandbox where the agent works, as well as to the two web tools. Each entry widens what the sandbox can reach, so the list should hold the sites the job reads. Networking is part of the `config` given to `client.beta.environments.create` in the Python SDK, while enabling the web tools is done on the agent.